Before letting his team run an automated reviewer, an engineering lead asks which GitHub operations it is permitted to perform. For the `/code-review` command of Anthropic's code-review plugin (repository anthropics/claude-plugins-official), the answer sits in the `allowed-tools` line of the command file's frontmatter:

```yaml
allowed-tools: Bash(gh issue view:*), Bash(gh search:*), Bash(gh issue list:*), Bash(gh pr comment:*), Bash(gh pr diff:*), Bash(gh pr view:*), Bash(gh pr list:*), mcp__github_inline_comment__create_inline_comment
```

Seven entries are gh CLI commands run through Bash: `gh issue view`, `gh search`, `gh issue list`, `gh pr comment`, `gh pr diff`, `gh pr view` and `gh pr list`. The eighth is the MCP tool `mcp__github_inline_comment__create_inline_comment`, which posts inline comments. Nothing else is on the list. The command's notes also direct Claude to use the gh CLI to interact with GitHub, for example to fetch pull requests and create comments, and say "Do not use web fetch."